**I tried guessing `https://claude.googleapis.com/v1/sessions` for Claude Managed Agents on Google Cloud. Is that the right shape for the endpoint?**

The host is right, but the path is longer. On Google Cloud (Anthropic managed), you create a Managed Agents session (beta) with a POST request to:

```
https://claude.googleapis.com/v1/projects/$ANTHROPIC_GOOGLE_CLOUD_PROJECT/locations/global/workspaces/$ANTHROPIC_GOOGLE_CLOUD_WORKSPACE_ID/invoke/v1/sessions
```

Read it in two parts. Everything up to `/invoke` names your project, the `global` location and your workspace ID. After `/invoke` comes the Create Session API path, `/v1/sessions`. This means `v1` shows up twice, once directly after the host and once after `/invoke`. Authenticate the request with a Google Cloud access token sent as a bearer token.